Some webhook endpoints on Claude's API platform belong to the organization itself. When one of these is created, the Compliance API activity has no workspace to report and omits the workspace field, as it does any time no workspace was recorded. When a workspace is recorded for the endpoint, its tagged ID shows up in a form like "wrkspc_01HX...". That field is `workspace_id` on the `platform_webhook_endpoint_created` activity, so parsers should allow for its absence.